A video editor, Rafael, wants Claude to move a 450 MB clip and several smaller renders into his connected storage app. He's unsure whether to do it from a chat or from his terminal.

The send limits for file transfers with connectors (beta) depend on where he works:

- Claude Code on your computer: up to 500 MB per file and up to eight files at a time.
- Chats and Claude Code on the web: up to 10 files at a time and up to 500 MB in total, with attached files up to 400 MB each.

His 450 MB clip is over the 400 MB attachment limit in a chat but within the per-file limit of Claude Code on his computer. The receiving app has a say too: it can set a lower size limit or accept only some file types.